**Finding out which MCP features are deprecated**

A developer who wants one list of the Model Context Protocol (MCP) features now in the Deprecated state can consult the specification's Deprecated Features registry. The state itself comes from SEP-2596, the feature lifecycle and deprecation policy. For the normative record of a deprecation, the places to look are the notice attached to the individual feature and the matching changelog entry, because the registry only derives its contents from them and is kept in line with them.